**No error from `Batches.New`, but I can't find Claude's reply anywhere on the returned value. Did I do something wrong?**

Nothing went wrong. The Message Batches API is asynchronous, so in the Go SDK `client.Messages.Batches.New` hands back a batch object describing the job, and the model's answers aren't part of it.

```go
batch, err := client.Messages.Batches.New(ctx, anthropic.MessageBatchNewParams{
    Requests: requests, // []anthropic.MessageBatchNewParamsRequest
})
if err != nil {
    log.Fatal(err)
}
fmt.Println(batch.ID, batch.ProcessingStatus)
```

Two fields matter here. `batch.ProcessingStatus` reports the state of the batch. `batch.ID` is the handle for everything that follows: pass it to `Get` to refresh the status, and once processing has ended, pass it to `ResultsStreaming` to read the replies. Save the ID if a different process will collect the results.